# Code review: verifying a Claude Enterprise MCP tunnel release

An engineer proposed this check ahead of a Helm install of the MCP tunnel stack, with a digest copied from the registry:

```bash
cosign verify \
  --certificate-identity-regexp '^https://github\.com/anthropics/(mcp-gateway|tunnel)/\.github/workflows/publish\.yml@refs/heads/main$' \
  --certificate-oidc-issuer https://token.actions.githubusercontent.com \
  us-docker.pkg.dev/anthropic-public-registry/charts/tunnel@<chart-digest>
```

**Only the chart is covered.** Anthropic's release workflow signs three artifacts: the Helm chart, the `tunnel-gateway` image (the proxy), and the `tunnel-client` image. Helm, Argo CD, and Docker check none of these signatures, so all three need a check before each install or upgrade.

**Provenance is missing.** Each artifact also needs `cosign verify-attestation --type slsaprovenance1`.

**The digest came from the wrong place.** An older signed release passes the signature check as well. Take the chart version and the three `sha256:` digests from the MCP tunnel releases page, which also publishes a new `--certificate-identity-regexp` value if the signing identity changes.

The corrected check runs in bash or zsh with cosign 3 or later:

```bash
(
  set -- \
    --certificate-identity-regexp '^https://github\.com/anthropics/(mcp-gateway|tunnel)/\.github/workflows/publish\.yml@refs/heads/main$' \
    --certificate-oidc-issuer https://token.actions.githubusercontent.com
  for REF in \
    us-docker.pkg.dev/anthropic-public-registry/charts/tunnel@<chart-digest> \
    us-docker.pkg.dev/anthropic-public-registry/images/tunnel-gateway@<gateway-digest> \
    us-docker.pkg.dev/anthropic-public-registry/images/tunnel-client@<client-digest>
  do
    cosign verify "$@" "$REF" > /dev/null &&
      cosign verify-attestation --type slsaprovenance1 "$@" "$REF" > /dev/null &&
      echo "Verified $REF" || exit 1
  done
)
```

Three `Verified` lines mean the release can be deployed by those digests or copied to a private registry. With fewer than three, it must not be deployed.